Model requests in a Claude Managed Agents session (beta, Claude API) can fail in three distinguishable ways, each with its own `type` in the `error` object of a `session.error` event. A request that hit rate limiting is reported as `model_rate_limited_error`. An overloaded model is reported, once automatic retries have been exhausted, as `model_overloaded_error`. Any failure caused by neither overload nor rate-limiting falls under `model_request_failed_error`.